"Best Practices", the closing part of `email-agent/agent/CLAUDE.MD` in Anthropic's anthropics/claude-agent-sdk-demos repository, gives the email-agent demo's agent three rules. The first, "Choose the right agent", rests on each agent being optimized for specific tasks. The second, "Provide context", asks for clear instructions to agents about what is being looked for. The third, "Format output properly", calls for markdown and email ID references for clarity.